If every Claude model in Claude Desktop on third-party (3P) is suddenly off after a configuration edit, check the type of the value given to the model block list. Writing a bare string such as `"opus"` where the list `["opus"]` belongs turns off all Claude models, not only the intended family. The condition lasts until the value is fixed. The key in question is `deniedModels`, which version 20.10192.0 or later recognizes.